**Which version and plan do I need for `claude mcp add --web`? My coworker on Max has it working with 2.1.330, and I'm on our Team plan.**

The minimum Claude Code version depends on your plan, so the same release can be enough for your coworker and too old for you. `claude mcp add --web`, the command that adds a remote MCP (Model Context Protocol) server to your claude.ai account as a connector, works from v2.1.330 onward on Pro, Max, and Ultra plans. Team and Enterprise plans need v2.1.332 or later. As a Team member, you have to be on at least v2.1.332.

Whatever the plan, you must also be signed in to Claude Code with a claude.ai login.